**Q: Slightly panicking here. I submitted a Message Batch to the Claude API, then noticed one request was flagged to bill a linked customer. I assume that kills the whole batch and I have to resubmit everything?**

The batch survives. Under Linked billing, the beta feature that charges Claude usage to a customer's own Claude organization, a batch request marked for the customer is refused individually. That one request gets an `errored` result with an `invalid_request_error`, while the batch's other requests run as usual.

So the mistake costs you only the flagged request, and nobody is billed for that one. Resend it as a request that you pay for, with `bill_to` set to `self` or with no `billing_policy` field.